A developer searches a repository for any threading setting, finds none, and concludes that each Claude API call uploads the full conversation. That conclusion can be wrong, since SDK helpers and tool runners are able to insert the relevant field themselves. Capturing an outgoing request settles it: look there for `thread`, the field of a message thread, the feature that limits later calls to their new messages.